**Q: When I pin tools in an `mcp_toolset`, should the names be something like `tickets_get_ticket` with the server name in front?**

No prefix. In the Claude beta Messages API, each entry in the pinned `tools` array is a `BetaMCPToolParam`, and its `name` is the tool's name exactly as the MCP server lists it, at least one character long. The `input_schema` is the server's schema copied verbatim, and `description` is optional.

```json
{
  "type": "mcp_toolset",
  "mcp_server_name": "tickets",
  "tools": [
    {
      "name": "get_ticket",
      "description": "Fetch one ticket",
      "input_schema": {"type": "object"}
    }
  ]
}
```

The server is already identified by `mcp_server_name`. Copying entries from a prior response's `mcp_tool_listing` block gives you the names and schemas in the right form.